`bedrock-runtime` is an Amazon Bedrock endpoint that exposes two APIs, InvokeModel and Converse. Claude Haiku 4.5, the legacy Haiku model released on October 15, 2025, is offered there in addition to its other platforms, such as the Claude API and Microsoft Foundry. Requests sent to this endpoint identify the model with a Bedrock-style model ID, which has a different form from the ID that the Claude API accepts. For Claude Haiku 4.5, that Bedrock-style value is `global.anthropic.claude-haiku-4-5-20251001-v1:0`.